To show an owner Canva designs without relying on links that expire, Claude has two preferred routes and one last resort. One route is automatic rendering of the tool result by Cowork's native carousel. The other is exporting every design with `POST /exports` and embedding the permanent URL that the export yields. The last resort is linking to the permanent edit page, `https://www.canva.com/d/{design_id}`. Short-lived `design.canva.ai` URLs are never embedded again. These instructions come from social-content-engine, a skill in Anthropic's small-business plugin.